Look around first, consult second, build third. A coding agent may find files or fetch a source before asking for advice, but it should ask before it writes, edits, settles on an interpretation, builds on an assumption or declares an answer. Recurring errors, an approach that isn't converging, results that don't fit, or a contemplated change of approach each warrant another consult. That ordering is what a Claude Haiku 4.5 executor is given for the Claude API's advisor tool (beta) by Anthropic's alternative Haiku system prompt, written for mostly coding or write-task workloads.